A packaging engineer replaced a spring with an elastic band so that his dispenser no longer matches a patent claim word for word. He wonders whether so close a substitute could still count. That question belongs to the doctrine of equivalents, which the fto-triage skill in the ip-legal plugin of Anthropic's claude-for-legal repository treats as a separate pass.

Claude first charts literal infringement, element by element. Then, for any element marked "no," it notes whether an equivalents read is plausible, looking at insubstantial differences or the function-way-result test.

The skill has Claude flag this analysis as requiring attorney judgment. Its reason is that prosecution history estoppel and claim vitiation are common bars to an equivalents argument, and this freedom-to-operate triage does not adjudicate them. The engineer gets a marked issue for patent counsel rather than a ruling.